Tamara Santos edits short promotional clips for a neighborhood bakery, and her latest cut has gaps. She needs a few seconds of footage she can't shoot herself, some background music and the sound of a door chime. She already works with Claude and wonders whether she can look for all of these through it.

The Claude Marketplace on claude.com has a plugin that matches her need: Shutterstock. A plugin there is an add-on that a user adds to Claude. According to the Shutterstock listing, it lets users search and download premium images, videos, music and sound effects for any project. Those categories cover the footage, the music and the chime.

To get it, Tamara opens https://claude.com/marketplace/plugins/shutterstock and selects "Add to Claude", which opens in a new tab.